**Telling users "what" versus "how far" during Claude's thinking**

Users waiting on a long Claude API response may want to know the topic Claude is handling or simply that work is advancing. For advancement, stream the estimated token count, a beta feature. For the topic, ask for thinking titles, also beta, by giving `display` in `thinking` the value `"titles"` in place of summaries. The application has to stream to get them and should cope with blocks that have no title.